A student building a capstone project wants live Zoom events to appear on a dashboard. Before writing any socket code she asks her mentor what kind of credential Zoom expects when a program opens that live channel.

Her mentor points to the Zoom plugin's WebSocket connection guide, kept in Anthropic's knowledge-work-plugins repository. According to that guide, Zoom WebSocket connections require a valid Server-to-Server OAuth access token, often shortened to an S2S OAuth token. The guide's example obtains it from an account ID, a client ID and a client secret, then passes it as the `access_token` parameter in the connection URL. The word "valid" carries weight, because the guide also says these access tokens expire after 1 hour. Her first task is therefore to get the token request working, and only then to open the WebSocket.